**Test plan: user profile IDs on Claude Models on Google Cloud (Google managed)**

Scope: a service that calls Claude Models on Google Cloud (Google managed) for its end customers. Each end customer has a user profile, and each request carries that profile's ID in the `anthropic-user-profile-id` header. The plan separates what a live call can prove from what only the service's own tests can.

*Case 1: malformed ID.* This platform answers a malformed ID with a `400`. Simulate that response and assert that the service logs it as a bad ID. Do not write the reverse assertion, since the absence of a `400` does not establish that the ID matches one of your user profiles.

*Case 2: well-formed ID that matches no profile of yours.* No live test can be trusted here, because such a request may still succeed, as it may on Amazon Bedrock. Test the service instead: given an ID missing from its record of created profiles, it must stop before calling Claude.

*Case 3: restricted customer.* The platform can refuse a request for a profile that has an open restriction or ban. Simulate a refusal and confirm that the service reports it clearly. The platform can refuse such requests, so avoid asserting that it always does.

*Case 4: sending project.* Requests with IDs should leave only from Google Cloud projects linked to the organization that creates your profiles. Assert at startup that the configured project is on your list of linked projects.

Cases 2 and 4 enforce the two sending rules shared with Amazon Bedrock: only IDs of profiles you created, and only from accounts or projects you linked.

*Fixtures.* Create test profiles well ahead of a live run. A new profile can take a minute or more to reach this platform.